**Recovering a task description that was just wiped**

A data analyst named Kwame writes long, careful task descriptions for Claude Code. Once he cleared four sentences by accident before sending them, and since then he has drafted each task in a text editor and pasted it over.

He types those tasks into agent view, the research preview screen opened with `claude agents`, where an input at the bottom dispatches new background sessions. Claude Code v2.1.323 added a shortcut that covers his accident: in agent view's input, `Ctrl+Y` restores cleared text.

With v2.1.323 or later, Kwame can write directly in the input. If he clears it by mistake, he presses `Ctrl+Y` and the text returns. Versions before that release may behave differently, and since agent view is in research preview, its keyboard shortcuts may change as the feature evolves.